Getting both live fragments and the finished tool input from the Claude API in Python takes one stream. Loop over its events and read `event.partial_json` whenever `event.type` is `"input_json"`; then call `stream.get_final_message()` and read `block.input` on each `tool_use` block. The fragments are unbuffered and unvalidated (fine-grained tool streaming) because the tool definition includes `"eager_input_streaming": True`.

```python
import anthropic

client = anthropic.Anthropic()
fragments = []

with client.messages.stream(
    model="claude-opus-5-6",
    max_tokens=65536,
    tools=[{
        "name": "save_code",
        "description": "Save source code",
        "eager_input_streaming": True,
        "input_schema": {
            "type": "object",
            "properties": {"code": {"type": "string"}},
            "required": ["code"],
        },
    }],
    messages=[{"role": "user", "content": "Write and save a sorting module."}],
) as stream:
    for event in stream:
        if event.type == "input_json":
            fragments.append(event.partial_json)
    final_message = stream.get_final_message()

inputs = [b.input for b in final_message.content if b.type == "tool_use"]
```